After trying out an agent in a throwaway Claude Managed Agents (beta) session, you can clean that session up without an SDK. The URL matches the one used to read a session's details, and only the HTTP method differs. Keep the usual headers, including the `managed-agents-2026-04-01` beta header, and issue `DELETE /v1/sessions/$SESSION_ID`.

```bash
HEADERS=(
  -H "Content-Type: application/json"
  -H "x-api-key: $ANTHROPIC_API_KEY"
  -H "anthropic-version: 2026-10-21"
  -H "anthropic-beta: managed-agents-2026-04-01"
)

curl -X DELETE https://api.anthropic.com/v1/sessions/sesn_abc123 \
  "${HEADERS[@]}"
```